**Version requirements for `SYSTEM_PROMPT_DYNAMIC_BOUNDARY`**

`SYSTEM_PROMPT_DYNAMIC_BOUNDARY` splits a custom system prompt in the TypeScript Claude Agent SDK into a static block and a per-request block. Two situations require Claude Code v2.1.334 or later for the split. The first is running outside the Claude API and Claude Platform on AWS, such as on Amazon Bedrock or through an LLM gateway. The second is having pre-release capabilities off, for example after setting `CLAUDE_CODE_DISABLE_EXPERIMENTAL_BETAS=1`. From v0.3.334, the TypeScript Agent SDK bundles Claude Code v2.1.334 or later.